**Troubleshooting entry: an MCP tunnel on Claude Platform won't connect**

MCP tunnels on Claude Platform are in research preview. In a tunnel stack, cloudflared is the component that makes the outbound connection to the tunnel edge. That connection is the first of three layers where a request can fail. The other two, inner TLS from Anthropic to your proxy and routing toward the upstream MCP server, come later in the diagnostic order.

*Symptom.* The tunnel does not connect.

*Where to look.* Start with the cloudflared logs, before inspecting anything else in the stack. Two common causes are worth checking.

*Cause 1: the token.* The `TUNNEL_TOKEN` given to cloudflared can be wrong in three ways. It may be missing altogether, it may have expired, or it may have been copied incorrectly. Confirm that a value is present, that it is still valid, and that it matches the original exactly.

*Cause 2: the firewall.* The tunnel needs outbound TCP/UDP on port 7844 to reach the tunnel edge. A firewall that blocks this traffic prevents the connection even when the token is correct. Ask whoever manages the egress rules whether port 7844 is open toward the edge.

*A message you can set aside.* While reading the logs you might see cloudflared warn about UDP receive buffer sizes. These lines are a tuning hint for QUIC. They do not report an error, so keep working through the token and the firewall when they appear.